Automatic parent directory creation applies to nested `mount_path` values in Claude Managed Agents (beta). `mount_path` sets where a file is mounted under the session's uploads directory, and any folders along that path are made as part of mounting. With this Python SDK entry, the `reports` and `q1` directories are created and the file appears at `/mnt/session/uploads/reports/q1/sales.csv`:

```python
{"type": "file", "file_id": "file_abc123", "mount_path": "/reports/q1/sales.csv"}
```